**Q: I ran the HTTPS check for the Claude Desktop older-servers change and it printed nothing. Silence means a pass, I hope?**

```bash
openssl s_client -connect git.example.com:443 \
  -cipher ECDHE+AESGCM -groups P-256:P-384:P-521 \
  </dev/null 2>&1 | grep -E 'Cipher is|sigalg'
```

No output isn't a pass. It means the check didn't run or didn't reach the server, so run it without the `| grep` part to see the error. For Claude for Government and Claude Desktop on third-party (3P), take the first result that matches, in this order: no output, `Cipher is (NONE)`, a `sigalg` value starting with `dsa` or `DSA`, and finally `Cipher is` followed by a cipher name. Only the last means the server needs no change, so a DSA `sigalg` takes precedence over a cipher name in the same output.